**What license is Anthropic's Rust library under? And does that license also cover my calls to Claude?**

Two separate things apply here. The Anthropic SDK for Rust, the `anthropic` crate that Anthropic maintains from version 0.1.0 on, is licensed under the Apache License, Version 2.0. That license is for the SDK software, which is currently a pre-release public beta. Your use of the Claude API, the service that the SDK sends requests to, is governed by your agreement with Anthropic. So look to Apache 2.0 for the terms on the library's code, and to your agreement with Anthropic for the terms on using the API through it.